# Which `ant` CLI version introduced which Claude model

A team that pins its copy of the `ant` CLI, Anthropic's command-line tool, can compare the pin with the release that first added support for the model it wants. The tool was first released as 1.0.0 on 2026-04-08, and four releases between April and June 2026 added models.

| Model | Release | Date | Added in the same release |
|---|---|---|---|
| claude-opus-4-7 | 1.2.0 | 2026-04-16 | token budgets, `user_profiles` |
| claude-opus-4-8 | 1.10.0 | 2026-05-28 | mid-conversation system blocks, `usage.output_tokens_details` |
| claude-mythos-5 and claude-fable-5 | 1.11.0 | 2026-06-09 | server-side fallbacks on refusal, client-side fallbacks middleware |
| claude-sonnet-5 | 1.13.0 | 2026-06-30 | the 20260318 web fetch and support tools |

**For claude-opus-4-7:** support arrived eight days after the initial release, so a pin at 1.0.0 or 1.1.0 is too early.

**For claude-opus-4-8:** look for 1.10.0. Version numbers compare numerically, so 1.10.0 comes after 1.9.0 and well after 1.2.0.

**For claude-mythos-5 or claude-fable-5:** 1.11.0 added both models together, along with support for server-side fallbacks on refusal. Some API providers do not support server-side fallbacks, and for those the same release added fallbacks middleware that runs on the client side.

**For claude-sonnet-5:** 1.13.0 is the release to reach. A pin at 1.12.0 (2026-06-09) came after the claude-mythos-5 and claude-fable-5 additions but before claude-sonnet-5 and before the 20260318 web fetch and support tools.